**Q: I came across something called Subtotal: For Shoppers in the Claude marketplace. What does it actually do?**

Subtotal: For Shoppers is a plugin that connects Claude to your own purchase history. The history comes from the retail accounts that you link through Subtotal, such as Walmart, Target and Amazon. After an account is linked, you can ask Claude about what you bought there.

The plugin has a second job as well. Brands can receive the purchases from a linked account, and Subtotal: For Shoppers lets you control which brands those are. Its marketplace listing sums up both jobs in one line: "Link your retail accounts, ask about your own purchases at Walmart, Target, Amazon and more, and choose which brands receive them."